**Keeping a missed date visible**

A due date that goes by with no completion recorded does not fade out of a law school clinic's deadline reports under the legal-clinic plugin (anthropics/claude-for-legal). The item reappears each time a report is run, and the passage of time does not close it; only an explicit resolution takes it out of that state. The plugin's `/deadlines` skill marks such an entry by moving it to `status: overdue`.